**Q: Does the "deleted within 30 days" rule for Claude chats cover the Anthropic API too?**

Don't assume that it does. That rule comes from Anthropic's consumer guidance on conversation deletion, which is written for products such as Claude Free, Pro and Max, including when accounts on those plans use Claude Code. For those plans, a deleted conversation disappears from the history immediately and is automatically deleted from the back-end within 30 days.

Anthropic's commercial products, such as Claude for Work and the Anthropic API, fall outside that consumer guidance. Their data deletion is documented separately, so if you send data through the API or use Claude for Work, check the commercial guidance for the terms that govern your data.